**Q: Do settings on a customer's Claude organization, like their IP allowlist or CMEK, follow their traffic into Linked billing?**

They don't. Once a customer moves off their own Claude API key, the requests billed to them through Linked billing run in your organization, under your data terms and rate limits. Four things of the customer's don't apply to those requests:

- zero data retention
- business associate agreement (BAA)
- customer-managed encryption keys (CMEK)
- IP allowlist

This holds even though the customer is the one paying. Weigh it before you make the move. Linked billing is part of Claude Platform OAuth, a Beta Service that can change during the beta and might not be suitable for production use.